**My understanding is that whatever model and tools an agent has in Claude Managed Agents are locked in for all of its sessions, so trying another model means making a second agent. True?**

Only the first half of the picture is right. The model, system prompt and tools are set on the agent object, which the Anthropic Java SDK creates with `client.beta().agents().create()`. A session isn't bound to those values, though. It can override them by using the `agent_with_overrides` form of the session's `agent` field.

Two limits apply. An override holds for that session only, so other sessions go on using what is set on the agent. The session also still needs an agent that already exists, because overrides don't replace the step of creating one.